`sampling/createMessageStreamed` is a method name that SEP-1577 (Sampling With Tools, created 2025-09-30) floated for the Model Context Protocol (MCP) but did not define. It appeared in a sketch of how streaming might later be added to sampling, the feature that lets a server request model output from the client: notifications would carry a payload, possibly alongside this new method. The SEP noted that delta types for results would have to be created, much like the streaming APIs of the Claude API and the OpenAI API. The idea was a possible follow-up, orthogonal to the SEP itself.